Phase 2 of Anthropic's legal adoption roadmap is the Pilot. Champions, the people leading early use of Claude, run real workflows with real matter data and measure success against pre-defined criteria. Time saved is a common metric, tracked as the team's cycle time on the pilot job before and after Claude. Another is how often a lawyer keeps Claude's draft without a meaningful rewrite. The roadmap says the two together help assess whether the pilot is working.